**Claude's memory**

Memory is a Claude feature that works only if it is turned on. When it is, Claude takes notes on important things the user shares and includes those notes in its context, the material it reads when responding. Claude is the author of the notes, unlike global instructions, which the user writes. The notes are in every chat, so memory takes up room in the context window each time.